**Q: We turned off the built-in models on our Claude apps gateway, and now developers who pick `fable` get a 400. What broke?**

With `auto_include_builtin_models: false` in `gateway.yaml`, the Claude apps gateway exposes only the models listed in the `models` block. For developers signed in to the gateway, the `fable` alias resolves to the ID `claude-fable-5`. When the list has no Fable 5 entry, their messages fail with an error that starts like this:

```
API Error: 400 model claude-fable-5 is not in the operator's model allowlist
```

The fix is to add an entry whose `id` is `claude-fable-5`. This version assumes an upstream named `foundry`, with your own deployment name as the value:

```yaml
auto_include_builtin_models: false
models:
  - id: claude-fable-5
    upstream_model:
      foundry: your-fable-deployment-name
```